An auction house's build job uploads the lot-description plugin, fetches the plugin record, and keeps logging last month's security result. In the Plugins API for Claude Enterprise, the plugin object carries only the scan of its served version, the one members get. The result for a new upload comes from the version's own `content_scan`:

```
GET /v1/organizations/plugins/{plugin_id}/versions/{version}
```

The same call is needed for a waiting version: one saved in claude.ai or stored by a Git synchronization that is held, while content scanning is on, until its scan finishes. The job can affect such a version. When an API upload becomes the served version, it cancels any wait, and the version that was waiting is then served only if someone chooses it. A successful API request that sets the served version also cancels any wait.